Gintaras Nwosu owns an internal catalog with a deployment helper plugin that few developers discover. He would like Claude Code to point it out by itself when someone opens a project where it fits, instead of him posting reminders in chat.

As the marketplace owner, he can attach `relevance` signals to catalog entries, and Claude Code then suggests the plugin when a project matches. Three conditions must all hold before those suggestions show up. The marketplace has to be registered on the developer's machine. An administrator has to list its name in `pluginSuggestionMarketplaces` in managed settings. The same policy also has to declare the marketplace's source, either through its `extraKnownMarketplaces` entry or through an allowlist entry. Anthropic's official marketplace is the exception on the last point: naming it is sufficient.